**Opting a tool loop out of message threads**

Not every Claude tool loop suits a message thread (beta), because a thread fixes `system` and `tools` for all of its turns. A loop that rewrites its system prompt between turns is one such case. In Anthropic SDK releases that ship the thread helper, the beta tool runner threads its requests by default on supporting platforms, so opting out takes an explicit argument at creation. Python code writes `tool_runner(..., thread=False)`, while TypeScript code writes `toolRunner({ ..., thread: false })`.